The `name` argument of the `anthropic_service_account` resource in the Anthropic Terraform provider (public beta) cannot be updated in place. Changing its value replaces the resource, which means Terraform destroys the existing service account and re-creates it. A service account here is a named non-human identity within the caller's organization. Replacement is refused while `deletion_protection` is `true`, its default, so that argument must be set to `false` and applied first.